Git relaying is the job a self-hosted Claude Managed Agents server does between a session's sandbox and your Git host. A session can begin with your repository already cloned into its sandbox, which lets the agent read the code and push its changes. That traffic passes through the server, which attaches your access token in transit, so the sandbox never receives the token. Only Git hosts that you have allowed are available to sessions.